**Q: I'm new to automating admin work with Ruby. Can the Anthropic SDK deal with connectors and our IP allowlist, or is that not covered?**

Both are covered from Anthropic Ruby SDK 2.19.0, released on 2026-12-09. That version added three resources to the Admin API: Connectors, Connector Requests and Connector Request Blocks.

For the IP allowlist, 2.19.0 added support for two operations, reading it and replacing it. The same release also added endpoints for Claude Tag Bundle repositories and for Claude Tag Bundle plugins. Check which version of anthropic-sdk-ruby your project has installed, and move to 2.19.0 or later if it is older than that.